**Questions developers ask about the Anthropic PHP SDK**

*Can a PHP application reach Claude through a cloud provider?*
Yes. The SDK has a client for each of three platforms. `Anthropic\Vertex\Client` serves Google Vertex AI, `Anthropic\Foundry\Client` serves Microsoft Foundry, and `Anthropic\Bedrock\MantleClient` serves Amazon Bedrock.

*Why can't the Vertex AI client be created with `new`?*
Its constructor is private. Install the `google/auth` package, which the client needs, and then call the static `fromEnvironment()` method with `region` and `projectId`:

```bash
composer require google/auth
```

```php
use Anthropic\Vertex;

$client = Vertex\Client::fromEnvironment(
    region: 'global',
    projectId: 'my-project-id',
);
```

*Is there an Agent SDK for PHP?*
No, the Agent SDK is not available in this language. PHP developers do have a tool runner in beta, called as `$client->beta->messages->toolRunner()`, and `StructuredOutputModel` classes that help with structured output. Through at least SDK version 1.22.0, neither works with the Bedrock or Foundry clients, where a manual tool loop and a raw schema take their place.

*Why does `$message->content[0]->text` sometimes throw?*
The `content` array of a message mixes block classes. An element can be a `TextBlock`, a `ThinkingBlock` or a `ToolUseBlock`, and reading `->text` throws if the first one is not a `TextBlock`. With extended thinking enabled, for example, a `ThinkingBlock` can occupy index 0. Loop over the array and read `->text` only where `$block->type === 'text'`.